**Q: Support-desk agent on Claude Fable 5.1. Which Claude API feature gives users status lines during tool use and keeps the reasoning out of view?**

**A:** Progress updates. These are the short notes Claude writes between tool calls, and the feature lets you show them while Claude's reasoning stays hidden.

Claude Fable 5.1 writes each note as its own `thinking` block, right before the tool call it introduces. The default `display` value, `"omitted"`, leaves those blocks empty. Set `display: "updates"` and send the `thinking-display-updates-2026-08-18` beta header, and every `thinking` block that has text is a progress update. Without the header, `"updates"` returns a 400 `invalid_request_error`.

The feature is in beta. Claude can skip an update before any tool call, and an update block can arrive empty, in which case you show nothing for it.